**Q: What does Hebbia actually do, and who uses it?**

Hebbia is an AI platform for institutional finance that builds research and diligence software for financial professionals. A "Working at the frontier" article published on claude.com on July 13, 2026 says Hebbia serves more than a third of the top 50 asset managers, along with tier-1 investment banks and law firms. Those customers base decisions on analyses spanning thousands of dense documents, where one wrong number can change the outcome of a whole deal. Divya Mehta, Hebbia's founding product manager, spends roughly half her time with the company's largest investment banking, private equity and credit customers.